Screenshots are how a wildlife charity compares its national chapters' Claude setups: each chapter admin captures the settings pages and mails them in. The head-office developer wants a side-by-side view that refreshes itself, plus a searchable copy of the grant-writing projects that chapters build in claude.ai.

Since the charity is on Claude Enterprise, the Compliance API covers both parts. It exposes the effective settings for each organization, meaning the settings in force there, which replaces the screenshots. Its chat, file and project endpoints return the underlying chats, files and projects from claude.ai organizations, the linked organizations where users chat and store content.

Both parts live under `/v1/compliance/*` and require a Compliance Access Key carrying the relevant scope; an Admin API key does not reach them. This coverage belongs to Claude Enterprise, and the content endpoints serve Claude Enterprise data only.